A founder of a six-person software startup handles all of her company's selling herself. She wants one place to find potential buyers, write to them and move them toward a meeting, and she wants the emails to sound as if they were written for each person. A larger company's sales director has the same need across a whole team of reps.

Apollo is built for both. It provides an end-to-end sales engagement platform, meaning software that helps companies find, engage and convert prospects, and it pairs that outreach with AI-powered personalization. Apollo serves thousands of sales teams, from startups to enterprise teams. The AI messaging inside the platform runs on Claude, Anthropic's model, which writes the outreach so that it is relevant to each recipient instead of generic and impersonal.